**Hooks in Claude Code**

A hook in Claude Code is deterministic code that runs at a fixed point in the agentic loop, the cycle in which a session starts, prompts arrive, tools get called and the turn ends. Because the code always runs at that point, a hook can guarantee a behavior. An instruction in a CLAUDE.md file works differently: a line such as "always format after editing" is a request, and Claude Code usually follows it. For a rule that must never be skipped, especially on a long run that nobody is watching, a hook is the better choice.